**Q: Writing a disaster runbook: a disk dies and takes all of `data/` with it on a Docker Compose MCP tunnel (Claude Enterprise). What's the first branch in the decision tree?**

Branch on whether you have a current backup of `data/`.

With a current backup, there are three steps:

1. Restore `data/` with the same owner and mode it had.
2. Update the server certificate, because the restored one can be expired. Depending on your case, you copy your own current certificate, copy the certificate from the first host, or renew it on the first host.
3. Create both containers again.

Without a current backup, you rebuild the directory: create it, store the connect token again without starting the stack, put the certificates back, and create both containers again. If the connect token is new, an Owner revokes the old one.